**Q: My MCP server needs the user's API key for another service. I assumed I could just pop up an elicitation form with a text field for it. That's what forms are for, right?**

No, asking for an API key through a form-style elicitation is an insecure practice. The Model Context Protocol proposal SEP-1036 (2025-07-22) points out that elicitation in the 2025-06-18 MCP specification was meant for non-sensitive information, gathered through structured in-band requests. In-band means that the data goes through the MCP client, typically in a form that the client renders.

API keys, passwords and other credentials must never transit through intermediary systems, so they must not pass through the client. SEP-1036 introduced URL mode elicitation for this case: the server directs the user to a trusted URL in their browser. The proposal is a historical record, so confirm details in the current specification.